To have Claude speak in a Slack channel only when tagged, any member can switch "Respond automatically" off. Plain-language instructions offer another form of control. "Never respond here unless someone tags you" restricts Claude, while "Feel free to jump in on anything about the deploy pipeline" invites it into a topic. Both controls belong to Claude Tag, as Anthropic described it on August 13, 2026.